**Can I use Managed Agents webhooks as the only feed for a history table of every session transition? I'd rather not poll anything.**

Not if the table must be complete, because Managed Agents webhooks are not a durable log. Anthropic makes up to three delivery attempts per endpoint for an event. Once the last one fails, the event is dropped: nothing holds it in a queue, and you receive no signal that it went missing. A gap in your table would therefore be invisible from the webhook side. Use webhooks for prompt notification, and pair them with a reconciliation job that lists or fetches the resources. With the Python SDK, that job can fetch a session's current state:

```python
session = client.beta.sessions.retrieve(session_id)
```